**Giving skill descriptions more room in the context window**

By default, Claude Code reserves 1% of the context window for the list of skills it shows Claude on every turn, and descriptions of the least-used skills are dropped when the list exceeds that share. To preserve more descriptions, enlarge the share, accepting that each turn then consumes more context. The fraction must be above `0` and no higher than `1`; `0.02` doubles the default of `0.01`. Set it as `skillListingBudgetFraction` in a user, project, local or managed settings file.

```json
{ "skillListingBudgetFraction": 0.02 }
```